**Q: I'm writing my first Agent Skill. The folder is called `dice`, but I wrote `name: roll-dice` at the top of `SKILL.md` because it reads better. I figured the name is just a label. Is that fine?**

It isn't. The `name` field is a short identifier for the skill, and it must match the name of the skill's folder. With a folder called `dice` and a name of `roll-dice`, your skill breaks that rule.

Change one of the two. If you prefer `roll-dice`, rename the folder, so that in a VS Code project the file sits at `.agents/skills/roll-dice/SKILL.md`. The frontmatter, which is the block between `---` lines at the top of the file, then includes:

```markdown
name: roll-dice
```

Any explanation of when the agent should use the skill belongs in the `description` field.